**Q: We're on Claude Enterprise, and a friend at a company on the Team plan already has "Install as app" for artifacts. I assumed it would be switched on for us automatically too. Shouldn't it be?**

No, the defaults differ between the two plans. On Enterprise plans, installing a Claude artifact as a desktop app is off until an Owner turns it on. Team plans have it on by default, which fits what your friend sees, although some Team organizations start with it off. These are the defaults Anthropic gave when it announced the beta for Claude Desktop on Mac and Windows on November 24, 2026. If your organization has a HIPAA-ready configuration or a hybrid deployment, it can't install artifacts as apps.